**Do I still have to open Claude Cowork as a separate thing before Claude can touch my files?**

Generally no. Anthropic says Claude Cowork, its product for carrying out tasks in your files and tools, is now part of Claude. You ask for what you need, and when a task calls for working with your files, Claude brings in Cowork's capabilities automatically. There is one exception to keep in mind: some organizations still have Claude Cowork separately. If you work in one of those organizations, Cowork remains its own thing for you; otherwise, asking Claude is enough to get Cowork's file-handling abilities when the task requires them.